**Finding what decides the API's dated revision**

While reviewing a genealogy app that summarizes old parish records, a new hire searches the code for the line that selects which revision of the Claude API it talks to. Nothing turns up, and she asks how the team would ever move forward.

Every request to the Claude API uses an API version. With the Anthropic TypeScript SDK (`@anthropic-ai/sdk`), requests use the API version that was current when the installed SDK's major version was released. The answer to her search is therefore the SDK's version among the app's dependencies.

Moving to a new API version means upgrading to a new major version of the SDK. A minor or patch update stays within the same major version and keeps the same API version. For example, SDK version 1.0.0 is the first to use API version `2026-10-21`.